# Reference: rerunning MCP tunnel setup, tool by tool

Run setup again on a Claude Enterprise MCP tunnel only when a step or fix calls for it. Research preview tunnels need release 3.0.0 or later. Helm commands assume `values.yaml` and the install name `mcp-tunnel`.

**Where setup never runs.** If your certificate option is your own server certificate, setup doesn't run. Installs made with `kubectl apply` require that option.

**What must survive.** The `mcp-tunnel` Secret (Helm, Argo CD) and the `data/` directory (Docker Compose) can hold a certificate authority (CA) that is already on the tunnel. Setup keeps that CA, so delete neither.

| Tool and situation | Action |
|---|---|
| Helm, `helm history mcp-tunnel -n mcp-tunnel` shows only a failed revision 1 | Run `helm uninstall mcp-tunnel -n mcp-tunnel`, which keeps the `mcp-tunnel` Secret, then install the chart again. |
| Helm, failed upgrade | Leave the release installed and repeat the same `helm upgrade`. |
| Helm, anything else | Leave the release installed and apply the change. With your own CA, put `--set setup.force=true` after `-f values.yaml`. |
| Argo CD | Set `setup.skip: false` and start a full sync. With your own CA, return `setup.skip` to `true` afterward. |
| Docker Compose, no token needed (as with your own CA) | Run `docker compose run --rm -T setup`. |
| Docker Compose, token needed or newly issued | Run the command below. |

```bash
(
  printf 'Setup token: '; read -rs API_TOKEN; echo
  export API_TOKEN
  docker compose run --rm -T -e API_TOKEN setup </dev/null
)
```

Both Compose commands run in the deployment directory of the first host only. On an added host, setup can put a second CA on the tunnel and replace that host's certificate. A successful Compose log ends with `init completed successfully`.